**Q: Can my AWS credentials read the Activity Feed on Claude Platform on AWS right away, or does something have to be enabled first?**

The Compliance API has to be turned on first, since the Activity Feed is part of it. That happens in the Claude Console, and the person doing it needs two things together: the Admin role and the `UpdateComplianceSettings` IAM action.

Once the Compliance API is on, AWS credentials work for two uses:

- reading the Compliance API's Activity Feed
- calling the Safety Cases API, which is in beta

If you lack the role or the IAM action, ask someone who holds both to enable it in the Claude Console.